**All I want is Claude's last answer after it's done using my tools. Shortest route in Go?**

Call `RunToCompletion` on a tool runner, the beta helper in Anthropic's Go SDK that executes tools and manages the request/response cycle. `client.Beta.Messages.NewToolRunner` takes two arguments: a slice of `anthropic.BetaTool`, and an `anthropic.BetaToolRunnerParams` that holds the request in its `BetaMessageNewParams` field.

```go
runner := client.Beta.Messages.NewToolRunner(
	[]anthropic.BetaTool{searchDocuments},
	anthropic.BetaToolRunnerParams{
		BetaMessageNewParams: anthropic.BetaMessageNewParams{
			Model:     anthropic.ModelClaudeOpus5_6,
			MaxTokens: 1024,
			Messages: []anthropic.BetaMessageParam{
				anthropic.NewBetaUserMessage(anthropic.NewBetaTextBlock(
					"Search for information about the climate of San Francisco",
				)),
			},
		},
	},
)

finalMessage, err := runner.RunToCompletion(ctx)
```

Here `client` comes from `anthropic.NewClient()`, `ctx` is a `context.Context`, and `searchDocuments` is a runnable tool defined earlier with `toolrunner.NewBetaToolFromJSONSchema`. `RunToCompletion(ctx)` yields the final message and an error, which you should check.